**Comparing the Four Intake Templates of the `/client-intake` Skill**

Claude for Law School Clinics, a plugin in Anthropic's claude-for-legal repository, describes an intake template (a question set for interviewing a client) for each of four practice areas. The table sets the topics of each `/client-intake` template side by side.

| File | Topics covered |
|---|---|
| `immigration.md` | status, entry, prior applications, country conditions, family, criminal history, timeline |
| `housing.md` | housing type, what happened, lease/payment, habitability, timeline |
| `family.md` | relationship, children, safety, existing orders, timeline |
| `consumer.md` | debt type, who's contacting, documentation, filed against, timeline |

Timeline is the one topic that all four share, and it closes every list. The immigration template has the longest list, with seven topics, while the housing, family and consumer templates have five each.

Their opening topics differ by area. Immigration begins with status, housing with the type of housing, family with the relationship, and consumer with the type of debt.

Three of the lists name earlier or existing legal steps. The immigration template covers prior applications, the family template covers existing orders, and the consumer template covers whether anything has been filed against the client. The middle of the housing list instead deals with what happened, the lease and payment, and habitability.

Some topics appear in only one list. Country conditions and criminal history belong to `immigration.md`, safety and children to `family.md`, habitability to `housing.md`, and documentation and who is contacting the client to `consumer.md`.